**Why did the chat answers grow after an upgrade?**

Users of a chat product may notice more text per reply once the product moves from an older Opus model to the newer one. If that newer model is Claude Opus 5, the longer replies are its default behavior: left uninstructed, it writes more to the user than its Opus predecessors. The remedy is a few lines in the prompt. Tell Claude Opus 5 directly to be brief, and a short conciseness instruction works well.